# Two features called "thread" on Claude Platform

The word "thread" names two unrelated things on Claude Platform, and code written for one does not work with the other.

| | Message thread (beta) | Session thread |
| --- | --- | --- |
| Where it lives | The Messages API only | Inside a Managed Agents session |
| How it is reached | The `thread` field on `POST /v1/messages` | Its own endpoints |

A developer who searches for a call to list, read or delete a message thread will not find one, because no such API exists. A message thread is short-lived conversation storage on the server. The application sends the conversation once, and subsequent requests to `POST /v1/messages` include just the new messages. Each of those requests returns the usual message object.

## What a message thread improves

Consider a coding agent that has made eighty tool calls. Without a thread, call eighty-one uploads the whole transcript, and the API validates and tokenizes all of it again. With a thread, that call stays small, and time to first token remains lower and steadier while the transcript lengthens. Long chats gain in the same way, since they too are extended multi-turn loops.

## What it leaves alone

Smaller request bodies do not lower the bill. Pricing with a message thread is the same as without one, and so are rate limits. A thread is also not a prompt cache: it caches nothing on the developer's behalf. Cache breakpoints remain the developer's choice, as in an unthreaded conversation, although some prompt caching limits differ when a thread is in use.